**Q: Earliest PHP SDK release that uses Claude API version `2026-10-21`?**

Version 1.0.0. It is the first release of the Anthropic PHP SDK (`anthropic-ai/sdk`) to use API version `2026-10-21`, so releases before 1.0.0 don't use it.

The reason lies in how this SDK handles API versions. Each request to the Claude API uses an API version, and the PHP SDK's requests use the one that was current when the SDK's major version came out. You reach a new API version by upgrading to a new major version. If your application is on a release older than 1.0.0 and you want `2026-10-21`, upgrade to the 1.x major version.